**Is Claude any use for actual bioinformatics, or just for writing up results?**

It's useful for the analysis itself. Claude can work as a research partner on genomic data: it analyzes gene expression data, picks out patterns, and helps you turn them into testable hypotheses about biological mechanisms. The work divides so that Claude takes on the computational bioinformatics and the literature synthesis, and you bring the domain expertise. Because Claude can process large datasets and search scientific literature, the two of you together can get from raw data to validated hypotheses in a fraction of the time a manual approach would take.